**Q: Our team has code on both Amazon Bedrock and `bedrock-runtime`. Surely `bedrock-runtime` supports everything the other does for changing Claude's effort between turns, plus more?**

Neither list contains the other. For per-message effort, the beta feature in which a `role: "system"` message with `output_config.effort` changes the level for later turns, support splits like this:

| Where | Models |
| --- | --- |
| Both | Claude Fable 5.1, Claude Opus 5.5 |
| Amazon Bedrock only | Claude Mythos 5.1 |
| Amazon Bedrock (`bedrock-runtime`) only | Claude Fable 5.2, Claude Mythos 5.2, Claude Opus 5.6, Claude Sonnet 5.6 |

Claude Mythos 5.1 is the model that breaks your assumption, since `bedrock-runtime` doesn't include it. To use a single model with per-message effort on both Bedrock options, choose Claude Fable 5.1 or Claude Opus 5.5.